**Python example for marking a customer ZDR-eligible after a list match?**

With the Anthropic Python SDK, call `client.beta.user_profiles.update` and pass the beta explicitly. Replace the `uprof_` ID with your end customer's user profile ID, and the `elst_` ID with the version of Anthropic's eligibility list that you matched against:

```python
import anthropic

client = anthropic.Anthropic()

profile = client.beta.user_profiles.update(
    "uprof_011CZkZCu8hGbp5mYRQgUmz9",
    policy_attestations={
        "efs_edc_20261119": {
            "type": "list",
            "eligibility_list_id": "elst_011CZkZEw1jJdr7oATSiWoB2",
        },
    },
    betas=["platform-efs-attestation-2026-11-05"],
)

print(profile.policy_attestations)
```

The returned profile's `policy_attestations` contains the zero data retention (ZDR) eligibility mark, which the last line prints.